Rafael, a game developer, returned from lunch to find that Claude had resumed an interrupted task on his SSH host without his input. A week later, on a Linux host that cuts off disconnected work, another interrupted task stayed stopped until he responded. He wants to know why the two cases differed.

While connected to the host in an SSH remote session, Claude Desktop can continue an interrupted turn by itself, with no one at the device. It does so in the session's permission mode.

The exception is the unattended time limit, which administrators can set on Linux hosts for Claude Desktop 6.6395.0 or later. If Claude Desktop knows that this limit ended the turn, it waits for the user instead. Rafael then selects **Try again** or sends a message. The limit also ends work that Claude Desktop continued by itself, once no one has been connected for that long.